An accounting-software team is choosing a machine for an agent that runs its tools in-house and remembers each client's bookkeeping conventions. A spare Windows server and a fresh Linux VM are both available.

The Linux VM is the one to use. Memory stores on a Claude Managed Agents self-hosted worker require a POSIX host, meaning Linux or macOS only, and a case-sensitive filesystem is recommended. The SDK worker, `EnvironmentWorker` (Python, TypeScript or Go), downloads each attached store into a directory beneath `/mnt/memory/`, so the parent directory has to be ready first. Before starting the worker, the team runs:

```bash
sudo mkdir -p /mnt/memory && sudo chown "$USER" /mnt/memory
```

The command creates the parent directory and gives the current user ownership of it. Setup stops there, because the worker creates the individual store directories on its own.